**`aws configure` and access key environment variables**

`aws configure` gives Claude Code on Amazon Bedrock its credentials by saving an IAM user's access key to a profile in your `~/.aws` directory:

```bash
aws configure
```

Access key environment variables are the alternative. They set an access key, or temporary credentials with a session token, in the current shell only. AWS warns against using an IAM user's access keys when you develop purpose-built software or work with real data.